**Q: My first user message is a project snapshot that I regenerate before each call. Fresh data is better, right?**

On a Claude model with preserved thinking, such as Claude Opus 5.5, regenerating it can invalidate the thinking that follows, fail the prefix check and return a 400 error. Build `system` and the first message once, then resend them unchanged on every request.

When a value in the snapshot changes, state the new value in its own text block of the outgoing user message, after any tool results. Do that only when it changes, and leave it there.

Also check what you persist. Any context your code adds to a message must be stored with that message. If only the user's typed words are saved, the next request puts different content in front of the same thinking.